**How React code reaches Zoom's iOS and Android SDKs**

To get from a React Native interface to MobileRTC on iOS or ZoomSDK on Android, the path crosses three intermediate layers. Nearest the platform SDKs is the native bridge, named `RNZoomSDK`. Above it is the JS wrapper, `ZoomSDK.ts`, and above that is `ZoomSDKProvider`, which the React UI reaches first. This layering of the Zoom Meeting SDK integration is set out in the partner-built Zoom plugin for Claude, in the anthropics/knowledge-work-plugins GitHub repository.